**Bringing earlier research work into Claude**

A researcher who used the separate desktop app for science work and wants that work in Claude should go to claude.ai/move-claude-science, the page for adding it. The reason for the move is that the standalone app has closed. Its product, Claude Science, is now offered within Claude as a feature to switch on, so the place to look for it is Claude and not a separate desktop program.